**Migration notes: replacing `AnthropicInferenceAccess` with a custom policy**

A chat backend on Claude Platform on AWS launched with `AnthropicInferenceAccess`, the smallest AWS managed policy that can run inference. That policy handles synchronous and batch work, with `CreateInference`, `CreateBatchInference`, `CancelBatchInference`, `DeleteBatchInference`, `CountTokens`, `CallWithBearerToken`, `Get*` and `List*`.

The backend never submits batches and uses one workspace. The `Get*` and `List*` wildcards still let it read every API resource outside Safety Cases, including files, skills, batch results, session history and memory stores in all workspaces. Narrowing that reach requires swapping in a custom policy with an explicit action list:

```json
{
  "Version": "2012-10-17",
  "Statement": [
    {
      "Effect": "Allow",
      "Action": [
        "aws-external-anthropic:CreateInference",
        "aws-external-anthropic:CountTokens",
        "aws-external-anthropic:GetModel",
        "aws-external-anthropic:ListModels",
        "aws-external-anthropic:GetWorkspace"
      ],
      "Resource": "arn:aws:aws-external-anthropic:us-west-2:123456789012:workspace/wrkspc_01AbCdEf23GhIj"
    },
    {
      "Effect": "Allow",
      "Action": "aws-external-anthropic:CallWithBearerToken",
      "Resource": "*"
    }
  ]
}
```

The first statement is the minimal set for synchronous inference on one workspace, and it is complete for a principal that signs requests with AWS SigV4. Two things that the managed policy supplied need checking before the switch.

1. **Authentication method.** This backend sends an API key, so it needs `CallWithBearerToken`. The action has no route and binds to no workspace ARN, which explains the second statement on `"*"`. A SigV4-only service would delete that statement.
2. **Workspace enumeration.** `List*` used to cover `ListWorkspaces`. That action is scoped to the account, so listing it beside the workspace ARN would not work. A service that enumerates workspaces needs one more `Allow` for `ListWorkspaces` with `Resource: "*"`.